**Q: If I turn on `replaceBuiltInOptions` in Claude Code, will `/model` show strictly my list and nothing else?**

Almost. Setting `replaceBuiltInOptions` to `true` inside `modelPicker` (v2.1.242 or later) shows your listed rows plus two others: **Default**, and a row for the model the session is already using.

Every other row is hidden: the built-in lineup, the rows Claude Code adds for entries in the `availableModels` allowlist, the models found by gateway discovery, and `ANTHROPIC_CUSTOM_MODEL_OPTION`.

With the default value, `false`, your rows are added after the built-in lineup instead, and Claude Code skips any listed model that the built-in lineup already covers.